**`time_bucket_width=1m` and the 24-hour cap**

`time_bucket_width=1m` asks Claude Platform's beta Usage and Cost Analytics API for per-minute buckets. At that width a request may cover no more than 24 hours, down from the usual 31-day maximum. Like the other widths, `1h` and `1d`, it also removes the option of leaving the end open: `ending_at` is required whenever `time_bucket_width` has a value.